**Getting plugins and their updates to a team**

A team lead has written Claude Code plugins and wants colleagues to install them and to go on receiving new versions, all from a catalog under the lead's control. The same need can arise across a whole organization. When the audience is a group you select and updates have to keep flowing to it, Claude Code's answer is to create your own plugin marketplace: a directory or repository holding `.claude-plugin/marketplace.json`, which lists the plugins and where each is fetched from.